Renate administers Claude for a travel agency where some agents have Claude browse through an extension and others use the browser inside the Claude Desktop app. She has started a spreadsheet with two columns of approved sites, expecting to enter and update each set in a different place.

One column is enough. On Team and Enterprise plans, owners control which websites Claude can access with an allowlist, which names permitted sites, and a blocklist, which names sites Claude should never access. The same list governs Claude when it works in Claude in Chrome, the extension that lets it read, click and navigate websites, and when it works in the Claude Cowork built-in browser in Claude Desktop. No separate list exists to maintain for the built-in browser, so a site that Renate adds once is covered in both places.